Forecasting what a professor is likely to emphasize, based on that same professor's past exams, is what `/law-student:exam-forecast` (Exam Forecaster) does. Having an IRAC (issue, rule, analysis, conclusion) essay graded on its structure, issue-spotting, rules and analysis calls for `/law-student:irac-practice` (IRAC Grader). Practice on Multistate Bar Examination (MBE) questions and essays, aware of jurisdiction and aimed at weak subjects, comes from `/law-student:bar-prep-questions` (Bar Prep Coach). Law students find these three in the `law-student` plugin of Anthropic's Claude for Legal repository.